**Should I read the file into a buffer myself?**

*Fairly new to Rust. There's a `report.pdf` sitting next to my binary that I'd like Claude to look at. I assume I open it, load everything into memory, and give that to the Files API?*

You can skip the manual reading. For a file stored on disk, the Anthropic Rust SDK builds the upload straight from its path with `Upload::from_path`. That call is awaited and can fail, so it takes `.await?`, and the media type is chained on after that:

```rust
use anthropic::Upload;

let upload = Upload::from_path("report.pdf").await?.content_type("application/pdf");
```

The `use anthropic::Upload;` line brings the type into scope. At this point you have an `Upload` value ready to send, and `client.files().upload(upload).await?` is the call that uploads it.